Noor installed Claude Code on her Mac with Homebrew and updated it this morning. Her administrator still says that her version is too old for the company's central settings, while a colleague's install is new enough.

The likely cause is the release channel. Homebrew's `claude-code` cask uses Claude Code's `stable` channel, and so do the apt, dnf, and apk install commands in Claude Code's docs. `stable` runs about a week behind `latest`, so a fully updated install can lag.

Her company is a Claude Desktop third-party (3P) organization that manages Claude Code from the Enterprise Admin Console. That needs Claude Code 2.1.336 or later, and in-app Google, Workforce Identity, and Entra ID sign-in need a later version still. Noor should switch to the `latest` channel, unless `stable` has already reached the version that her organization needs.